**Q: Which attributes can I read from an `anthropic_beta_skill`? I want the newest version's ID.**

Read `latest_version_id`, which is the ID of the skill's newest version. The Anthropic Terraform provider's `anthropic_beta_skill` resource has seven read-only attributes in total. Besides `latest_version_id`, there is `id`, the skill's unique identifier, and `type`, the object type. `created_at` records when the skill was created, while `updated_at` records when its latest version was last updated. `source_sha256` maps file paths to the SHA-256 of each file uploaded from disk.

The last one, the top-level `source`, says where the skill comes from and is `custom` for a skill that Terraform manages. It is separate from the `source` inside a `file` block, which is a path on disk.